**I'm new to equity research and using Anthropic's initiating-coverage skill. What should the first page of the report look like?**

Task 5 of the initiating-coverage skill, in the anthropics/financial-services repository, spells out the Page 1 format. It carries an "INITIATING COVERAGE" header and a thesis-focused title, and a generic title fails the check. The page also needs a complete rating box, a stock price chart embedded as Figure 1, and a financial summary table. Years are marked "A" for actual and "E" for estimate, as in "2024A" and "2025E". Finally, there are 3-4 detailed bullets that use the ■ character, and each bullet has a bold header followed by 3-5 sentences.